Late-onset events, in Anthropic's clinical-trial-protocol skill, are events that occur after the 30-day follow-up period. The skill's guidance does not drop them automatically. If a participant contacts the site about such an event and it is potentially related to the study intervention, the site reports it as an adverse event (AE). The rule belongs to the Step 4 operations subskill, `04-protocol-operations.md`, in the anthropics/healthcare repository.